# The memory tool in a Claude API request

The memory tool lets Claude keep information across conversations in files under a `/memories` directory. It runs client-side: Claude asks for file operations, and the developer's application carries them out. Putting it to work takes two steps. The first is to list the tool in the request's `tools` array. The second is to write a handler for each memory command, one that refuses any path outside `/memories`, a safeguard known as path traversal protection.

The first step is short. This Python request enables memory for `claude-opus-5-6`:

```python
import anthropic

client = anthropic.Anthropic()

message = client.messages.create(
    model="claude-opus-5-6",
    max_tokens=2048,
    messages=[
        {
            "role": "user",
            "content": "Help me respond to this customer service ticket.",
        }
    ],
    tools=[{"type": "memory_20250818", "name": "memory"}],
)

print(message)
```

Those two keys are all the configuration there is. The `name` has to be `memory`, and there is no input schema to write, because Anthropic provides the tool. The call goes through `client.messages.create` without a beta header, since the memory tool does not require one. The SDK helpers and the tool runner are the parts that sit in the beta namespace.

The second step follows the standard tool-use loop. The reply to a request like this one finishes with a `tool_use` block asking for a memory operation, such as `view /memories`. The application performs that operation, places the output in a `tool_result` block, and sends the conversation back so that Claude can carry on. When the handler is written by hand, it reads the `command` field from the block's `input` and routes the request to the matching operation.